Priya manages a small product team, and every planning call ends the same way: decisions get made, and then the actual work waits until someone has time that afternoon. She wonders whether an assistant could sit in on the call and begin while people are still talking.

Claude Meetings does this. Anthropic introduced it in beta on November 12, 2026. It lets Claude join a video call as a visible participant, follow the conversation and start on work during the meeting. Anthropic's example is a team planning a customer event: someone says, "Claude, start a doc for this plan," and Claude writes up what the team has said so far while the discussion continues. On Priya's calls, her teammates would see Claude among the participants.